The Google Cloud setup steps for platforms are a separate set of instructions for Enterprise Frontier Safeguards (EFS), Anthropic's beta offering that stores encrypted copies of covered Claude prompts and responses. They serve companies that want to offer EFS to their own customers. Such a company follows these platform steps in place of the standard EFS setup for Google Cloud's Agent Platform.